**Security is asking why I need cluster-admin to install self-hosted Claude Managed Agents on Kubernetes. What do I tell them?**

Tell them what the install creates: namespaces, Roles, and a ClusterRoleBinding. That is why it calls for cluster-admin rights or the equivalent.

Two namespaces are involved: `cma-server` for the servers and `cma` for the dispatcher and sandbox pods. You create each with `kubectl` and give both the same pod security labels:

```bash
kubectl create namespace cma-server
kubectl label namespace cma-server pod-security.kubernetes.io/enforce=restricted pod-security.kubernetes.io/enforce-version=latest

kubectl create namespace cma
kubectl label namespace cma pod-security.kubernetes.io/enforce=restricted pod-security.kubernetes.io/enforce-version=latest
```

Your reviewers can see there that both namespaces enforce the `restricted` level at version `latest`.